An IT administrator at a language school is asked to send the web developer whatever Zoom values he needs. The site will offer live chat to prospective students and also let them book a call back for later. She sees two different values and cannot tell which goes with which feature.

The Contact Center Web preflight runbook in the partner-built Zoom plugin, from Anthropic's knowledge-work-plugins repository, separates them by use. In a Zoom Contact Center integration, `entryId` is the credential for chat, video and ZVA entry points. `apiKey` is the credential for scheduled callback and campaign/tag use cases.

She therefore sends `entryId` for the live chat and `apiKey` for the scheduled callback. The runbook adds one condition: if in-client app behavior is needed, the Zoom App credentials and required scopes must be verified as well.